**Decision guide: matching a request to a DeepEval plugin skill**

The Claude marketplace lists a plugin called DeepEval at claude.com/marketplace/plugins/deepeval. Its skills add DeepEval evaluations, tracing, datasets, Confident AI reports and iterative improvement loops to AI applications. Each skill's description states the request that is meant to trigger it, and those descriptions can be turned into three questions.

**Is the goal to evaluate or improve the application?** That points to the `deepeval` skill, which provides the DeepEval evaluation workflow for AI agents and LLM (large language model) applications. Its trigger covers an AI agent, a tool-using workflow, a multi-turn chatbot, a RAG (retrieval-augmented generation) pipeline, or an LLM app. A developer who says "I want to evaluate my tool-using workflow" is making this kind of request.

**Is the goal to send OpenTelemetry data?** A user who wants to send OpenTelemetry or OTLP (OpenTelemetry Protocol) traces or spans from something like an LLM app, agent or RAG pipeline matches `deepeval-otel`. This skill exports the raw OpenTelemetry traces of an AI application to Confident AI's Observatory. "Send my agent's OTLP spans to Confident AI" fits here.

**Is the goal to add DeepEval's own tracing?** The match is `deepeval-tracing`, whose job is to instrument an AI application with DeepEval's native tracing so that Confident AI shows how the application behaves. It is meant to trigger when the user wants DeepEval tracing or `@observe` added to an application such as an LLM app, agent or RAG pipeline. "Add `@observe` to my RAG pipeline" is an example.